**When a policy mod starts blocking entire plugins in Claude Code**

After a move to Claude Code v2.1.326 or later, users may lose a plugin's MCP servers and its `hooks/hooks.json` hooks where an organization's policy mod previously removed just the hooks module, the part that runs mod code. To restore the narrower effect, guard each such rejection in the JavaScript `plugin.register` hook:

```javascript
if (e.provides) return next({ ...e, provides: { ...e.provides, modules: [] } })
return { refuse: 'Acme policy: mods may not call ' + blocked.join(', ') }
```

Here `blocked` holds the disallowed calls found. The cause is the wider meaning that `{ refuse }` has from that version on.